An analyst's notebook still runs without errors, yet the pull request review in the Claude Cookbooks repository remarks on the model name it uses, `claude-sonnet-5`. She wonders why a working model draws a comment. The `model-check` command, defined in `.claude/commands/model-check.md`, has a category called superseded, meaning that the model is still served while a newer model exists in the same family. Its examples are:

- `claude-opus-5`
- `claude-opus-4-8`
- `claude-sonnet-5`
- `claude-sonnet-4-6`
- `claude-fable-5`

Her notebook works because `claude-sonnet-5` is still served. The remark appears because the command lists `claude-sonnet-5-5` among the current public models. For a superseded ID, Claude recommends moving to the latest model in the family, unless the file pins the older one for a documented reason.